**GitHub repositories and self-hosted sandboxes**

GitHub repositories are not mounted by Anthropic into self-hosted sandboxes for Claude Managed Agents (beta). Supplying code to a session is therefore the developer's task, and it has two parts. A reference to the code, for instance a commit SHA, is passed in the session's `metadata`. Then the developer's spawn script or `--on-work` handler, the code that `ant beta:worker poll` calls to launch a sandbox for a claimed session, retrieves the session, reads the reference and places the files in the working directory before any tool runs.